Turning a saved `main.tf` into real Cloud Storage buckets takes one gcloud sign-in and three Terraform commands. This holds for companies offering Enterprise Frontier Safeguards (EFS), which is in beta, to their end customers on Claude models on Google Cloud (Google managed). The sequence opens with `gcloud auth application-default login`, followed by `terraform init`. Next, `terraform plan -out=efs.plan` writes the plan to a file named `efs.plan`, and `terraform apply efs.plan` applies it.